If Claude seems to be ignoring new messages in a Slack channel where it hasn't posted lately, tag it with `@Claude` to bring it back. Claude Tag may stop reading a channel's new messages after Claude has been silent there for some time, although it keeps up with threads it has already joined. Channels attached to on-call are exempt. The pause happens only in the remaining channels that are set to **Respond automatically**.